**Q: If Claude wraps an `rm -rf ~` in parentheses or sticks it inside `$(...)`, does Claude Code still catch it?**

Yes. Claude Code checks `rm` and `rmdir` commands for critical paths, meaning protected directories such as the filesystem root, your home directory, and your working directory. That check also looks inside nested commands: a subshell with `(...)`, a brace group with `{ ...; }`, command substitution with `$(...)` or backticks, and process substitution with `<(...)`. It recognizes the home directory in both of these:

```bash
(rm -rf ~)
echo "$(rm -rf ~)"
```

No allow rule approves a removal recognized this way. The check can still miss some commands, so it doesn't replace an operating-system control such as sandboxing.